**Q: I'm new to quarterly taxes and honestly just want one number to pay. Why is the tax-season-organizer skill set up to give me a paragraph along with it?**

The skill, part of Anthropic's small-business plugin, treats a dollar figure with no context as a failure mode. It instructs Claude to state an estimated quarterly payment together with its assumptions: the federal bracket, the business structure, whether prior-year safe harbor data exists, and what was left out.

Its sample wording, with an illustrative amount, reads: "Based on 22% federal bracket, sole proprietor structure, and no prior-year safe harbor data: **Q2 payment ≈ USD 6,500**. State taxes not included. QBI deduction not applied. Review with your accountant." The bad version is the bare line "Your Q2 estimated payment is USD 6,500."